# Defining tools for the Java SDK tool runner

The tool runner is a beta helper in Anthropic's SDKs that runs tools when Claude calls them and sends the results back. In the Java SDK, a runnable tool has two parts: an input class that describes the parameters, and a lambda that does the work. The factory method `BetaRunnableTool.of(InputClass.class, input -> ...)`, from `com.anthropic.helpers.BetaRunnableTool`, joins them.

```java
@JsonClassDescription("Add two numbers together")
static class CalculateSum {
    @JsonPropertyDescription("First number")
    public double a;

    @JsonPropertyDescription("Second number")
    public double b;
}

BetaRunnableTool calculateSum = BetaRunnableTool.of(
    CalculateSum.class,
    input -> BetaToolResultBlockParam.Content.ofString(
        String.valueOf(input.a + input.b)));
```

Both annotations are Jackson annotations, imported from `com.fasterxml.jackson.annotation`. `@JsonClassDescription` sits on the class and provides the description of the whole tool. `@JsonPropertyDescription` sits on each public field and describes that one parameter. The lambda receives the parsed input as an instance of the class, so it reads `input.a` and `input.b` as ordinary public fields.

No tool name appears in the code, because the SDK snake-cases the class name: `CalculateSum` is presented to Claude as `calculate_sum`. The schema is generated as well, from the annotated fields:

```json
{
  "name": "calculate_sum",
  "description": "Add two numbers together",
  "input_schema": {
    "type": "object",
    "properties": {
      "a": { "description": "First number", "type": "number" },
      "b": { "description": "Second number", "type": "number" }
    },
    "required": ["a", "b"],
    "additionalProperties": false
  },
  "strict": true
}
```

Each `double` field maps to `"type": "number"`, and both fields are listed under `required`. The schema sets `additionalProperties` to `false`, and the tool itself is marked `"strict": true`, which is the setting for strict tool use.